# Design note: what Claude for Word connects to

**Scope.** This note is for an IT team planning a rollout of Claude for Word, the Word add-in that is generally available on Pro, Max, Team, and Enterprise plans. It covers accounts, outside context, and the neighboring Microsoft 365 apps.

**Account model.** In the standard setup, each person opens Word, activates the add-in, and signs in with a Claude account. Activity in the add-in is tied to that existing account and falls under the same usage limits, so Word work should be planned as part of the account's ordinary usage.

**Alternative for routed AI traffic.** Some organizations send AI traffic through a third-party platform. Four routes qualify for a deployment in which the admin rolls out the add-in with no individual Claude accounts:

- Amazon Bedrock
- Google Cloud Vertex AI
- Microsoft Foundry
- an LLM gateway

**Extending the add-in.** Claude for Word supports two mechanisms with different purposes. Connectors bring external context into the document. Skills apply reusable task recipes. A team that needs material from outside the file should look at connectors, while a team that repeats the same procedure should look at Skills.

**Cross-app context.** Claude for Word shares context with Claude for Excel, Claude for PowerPoint, and Claude for Outlook. One conversation can therefore reach across the user's open document, workbook, deck, and inbox.

**Known issue.** After the September and October 2026 Microsoft 365 updates on Windows, some users were missing their chat history and uploaded skills in the Claude add-in, and Anthropic was working with Microsoft on a solution.